**Knowing which choice is active**

Grace uses a Claude Code mod that a teammate wrote, and its pane lists three actions. Before committing to one, she wants to know which is selected, and she has asked the author to add an arrow next to it.

No arrow is needed. In a mod's pane, the `Button` that holds the keyboard focus draws in inverse video, and Tab moves the focus between controls. The author's JavaScript, with `noop` as an empty placeholder callback, looks like this:

```javascript
const noop = () => {}

Box({
  flexDirection: 'column',
  children: [
    Button({ key: 'save', label: 'Save', onPress: noop }),
    Button({ key: 'next', label: 'Next', hotkey: 'n', plain: true, onPress: noop }),
    Button({ key: 'skip', label: 'Skip', dimColor: true, onPress: noop }),
  ],
})
```

After Grace presses Tab twice, the second button, `n: Next`, is the one in inverse video.